**Input tokens × requests per case: screening a prompt edit**

The product of per-request input tokens and requests per case is the price of a prompt instruction. It matters when an eval hill-climb on a Claude-powered app aims to cut cost and the candidate change is prompt text. Work out this product first and set it against the saving predicted for the change. Some candidates fail the comparison on paper, and those can be dropped before a round is spent on them.